Code that Claude executes locally on your behalf is kept inside an isolated virtual machine. A folder that you haven't connected can't be read or written, and your egress settings decide what network access is allowed. These three boundaries describe how Claude Cowork behaves when running code on your computer through Claude Desktop. They matter to paid-plan users (Pro, Max, Ultra, Team, Enterprise), who get Cowork on macOS, Windows and Linux (beta).